**Q: So here's my situation: I want something in our Zoom channels that responds when people type slash commands, but a teammate wants posts to come from real users. How do we pick between Zoom's two chat APIs?**

The decision checklist in the Zoom plugin's team-chat skill, from Anthropic's knowledge-work-plugins repository, settles it with two rules. If you need to post to a channel "as a bot" and handle slash command interactions, use the Chatbot API. If you need to post "as the user" and respect the user's channel membership, use the Team Chat API. Your slash command idea falls under the Chatbot API, which authenticates with client credentials. Your teammate's idea falls under the Team Chat API, which uses User OAuth with the authorization code grant.